# Which List Memories request fits your platform

List Memories is a beta endpoint that lists the memories (text documents) in one memory store. The route is `GET /v1/memory_stores/{memory_store_id}/memories`, with a store ID of the form `memstore_...` in the path. Across the Claude API, Claude Platform on AWS and Google Cloud (Anthropic managed), the requests below share the headers `anthropic-version: 2026-10-21` and `anthropic-beta: agent-memory-2026-07-22`. They differ in base URL and authentication.

**Choose this on the Claude API.** The API key goes in as a bearer token.

```bash
curl https://api.anthropic.com/v1/memory_stores/$MEMORY_STORE_ID/memories \
    -H 'anthropic-version: 2026-10-21' \
    -H 'anthropic-beta: agent-memory-2026-07-22' \
    -H "Authorization: Bearer $ANTHROPIC_API_KEY"
```

**Choose this on Claude Platform on AWS.** The region is part of the hostname, curl signs the request with SigV4 from AWS credentials, and the workspace is named in a header.

```bash
curl https://aws-external-anthropic.$AWS_REGION.api.aws/v1/memory_stores/$MEMORY_STORE_ID/memories \
    -H 'anthropic-version: 2026-10-21' \
    -H 'anthropic-beta: agent-memory-2026-07-22' \
    --aws-sigv4 "aws:amz:$AWS_REGION:aws-external-anthropic" \
    --user "$AWS_ACCESS_KEY_ID:$AWS_SECRET_ACCESS_KEY" \
    -H "x-amz-security-token: $AWS_SESSION_TOKEN" \
    -H "anthropic-workspace-id: $ANTHROPIC_AWS_WORKSPACE_ID"
```

**Choose this on Google Cloud (Anthropic managed).** The project and workspace belong to the URL, the route follows `/invoke`, and the bearer token comes from `gcloud`.

```bash
curl https://claude.googleapis.com/v1/projects/$ANTHROPIC_GOOGLE_CLOUD_PROJECT/locations/global/workspaces/$ANTHROPIC_GOOGLE_CLOUD_WORKSPACE_ID/invoke/v1/memory_stores/$MEMORY_STORE_ID/memories \
    -H 'anthropic-version: 2026-10-21' \
    -H 'anthropic-beta: agent-memory-2026-07-22' \
    -H "Authorization: Bearer $(gcloud auth application-default print-access-token)"
```

When moving a script between platforms, watch where the workspace goes. The AWS request sends it as `anthropic-workspace-id`, the Google Cloud request embeds it after `/locations/global/workspaces/`, and the Claude API request shown here names none. All three end with `/v1/memory_stores/$MEMORY_STORE_ID/memories`.